Users of a gardening advice app ask about leaf spots and aphids, yet Claude rarely opens the plant-diagnosis instructions that the developer wrote. The one-line summary at the top of those instructions says only "Plant knowledge."

That summary is the `description` field of an Agent Skill, the Claude Platform feature that packages instructions in a `SKILL.md` file. The field is what makes discovery possible: at startup only each Skill's name and description are pre-loaded, and Claude reads `SKILL.md` only once the Skill becomes relevant.

A good description is specific, includes key terms, and covers two things: what the Skill does, and the triggers or contexts in which to use it.

```yaml
description: Diagnoses plant diseases and pests and suggests treatments. Use when the user mentions leaf spots, wilting, aphids, or mildew.
```